**How to get one Pin onto Pinterest with the MakeBox for Pinterest plugin**

The MakeBox for Pinterest plugin for Claude can take a single Pin, meaning one Pinterest post, from raw material to publication. A first run can follow these steps.

1. **Check the account.** The `connect-pinterest` component checks the MakeBox for Pinterest account and connects Pinterest accounts. It also disconnects them. It can explain the plans, the monthly Pin allowance and any errors that appear. The plugin includes a connector called Makebox Pinterest, and the address it connects to is pin.makebox.ai.

2. **Supply facts and media.** The `create-pin` component writes one Pin at a time, and it works from the facts and media that the user provides. The Pin can be an image, a carousel or a video.

3. **Review the draft.** Before publishing or scheduling, `create-pin` shows the Pin for approval.

4. **Choose the timing.** After approval, the Pin is either published immediately or scheduled through MakeBox for Pinterest.

A panel offers a visual route. The `pinterest-workspace` component opens the MakeBox for Pinterest panel beside the chat, where Pins can be created with file upload. The same panel lets the user review the queue, boards, journal and analytics. This route has a condition: it is available only when the client supports MCP Apps.